**Lifetime and reuse limits of a `request_uri`**

A `request_uri` comes from a pushed authorization request in Claude Platform OAuth linked billing (beta), and it has two limits. It expires 10 minutes after you create it, and it works a single time. If a person arrives at the approval page with one that is past either limit, the page displays an error. The browser is not sent back to your app, so your redirect URI never hears about the failure. The person needs a new pushed authorization request before they can approve.